To see the history of events for a mailbox in the Zoom Mail API, an integration sends GET to `/emails/mailboxes/{email}/history`, whose operation ID is `list_mailbox_history`. Fetching the mailbox's profile is also a GET, sent to `/emails/mailboxes/{email}/profile`, with operation ID `get_mailbox_profile`. The Zoom plugin in Anthropic's knowledge-work-plugins repository records both endpoints in its Mail reference file.